Nobody is reviewing each step when an agent builds a user interface over a long autonomous run, so Claude needs its own means of checking correctness. That need increases with task length for current Claude models, including Claude 4.6 and later models and Claude Haiku 4.5. The recommended response is to provide verification tools. For UI work specifically, a developer can supply a browser automation MCP server, the browser use tool, or the computer use tool.